# Questions and answers on baselines and ratios

These answers reflect the checklist for the `incident-investigate` skill in Anthropic's claude-tag-oncall plugin.

**Traffic at 09:00 Monday differs from 08:00 Monday. Is that abnormal?**
That comparison proves nothing, because traffic follows a daily and weekly shape. For "is this level unusual?", the control is the same hour on previous same-weekdays. The minutes just before onset are the right control for a different question, "when did it start?".

**An anomaly monitor says the metric is below its band. Has traffic collapsed?**
Not necessarily, since "below the band" is not "near zero". A burst inside the lookback window inflates the band, which makes normal traffic read low. A long dip pulls the band down, so a "recovered" state may only show that the detector adapted.

**Can error traces be divided by success logs to get an error rate?**
Not when the two are sampled differently. Traces and some log indexes are sampled, often with error paths kept at a higher rate than success paths.

**One probe location reports a failing synthetic check. Is that an outage?**
It is treated as a probe problem until a second location or a real-user signal agrees.

**Is 500 errors a lot?**
It depends on the denominator, which must match and be named. Over an hour at 50k rpm, 500 errors is 0.017%.

**The error ratio fell. Are things improving?**
Possibly not. If clients gave up and requests dropped, the denominator moved too, and the ratio can fall while absolute failures climb. Post numerator, denominator and ratio together, with a unit beside every number (ms or s, bytes or bits, per-second or per-minute, percent or ratio).